**Why per-change numbers may not sum to the total speedup**

Latency changes to a Claude API workload interact, so adding up their individual contributions can give a number different from the total gain. A measured search on an eval accepts this mismatch. It describes each kept change by taking the chosen configuration, removing only that change, and recording how three things move: seconds, quality and cost per task. That three-part movement is called the change's share, and it describes the change within that particular result.